An office manager who had been reading about AI browser helpers asked a colleague in late 2025 what the maker gained from letting ordinary people try one early. For Claude in Chrome, Anthropic's extension that lets Claude act inside the Chrome browser on a user's behalf, the company gave its reasoning in August 2025. It said the research preview allowed it to partner with trusted users in authentic conditions. The purpose, in Anthropic's words, was "revealing which of our current protections work, and which need work." The protections in place at that point included site-level permissions that users could grant or revoke and confirmations before high-risk actions such as purchasing. The pilot began with 1,000 Max plan users (Max then included what are now the Max and Ultra plans).